A developer at a small travel agency has a prototype in which Claude opens airline sites and compares fares. It ran well in a scratch browser, and she now wants to use it for real bookings.

The prototype uses the browser toolset (`browser_toolset_20260801`) from the beta helpers of the Anthropic TypeScript SDK, with her own driver, the subclass that controls the browser. Pages that the model visits steer its actions: one may try to point the browser at internal services, pull files off the host or trigger consequential actions. All seven safeguards belong in place before the driver touches anything but a throwaway profile:

1. Pass a `urlPolicy`.
2. Intercept requests in the driver.
3. Put egress rules on the browser's container.
4. Pass a `filePolicy`, or leave `file_upload` off.
5. Gate consequential actions with `confirm`.
6. Isolate the browser.
7. Treat whatever a page returns as untrusted.